**The Windows message pump in Zoom Video SDK applications**

A Windows message pump is a loop that retrieves and dispatches Windows messages, and the Zoom plugin's `video-sdk/windows` skill marks it critical for Zoom Video SDK for Windows callbacks to work. On each pass of the main loop, an inner loop calls `PeekMessage` with `PM_REMOVE`, then `TranslateMessage` and `DispatchMessage`. Application logic runs next, followed by `Sleep(10)`.

```cpp
bool running = true;
while (running) {
    MSG msg;
    while (PeekMessage(&msg, NULL, 0, 0, PM_REMOVE)) {
        TranslateMessage(&msg);
        DispatchMessage(&msg);
    }

    // Your application logic here
    Sleep(10);
}
```